Nadia handles deployments for an online florist. She wants Claude to deploy to the staging site, which means handing it the staging database address that she stores as a GitHub secret.

With the Claude Code Base Action, which runs Claude Code in GitHub Actions workflows, custom environment variables travel through the `env` object inside the `settings` input. Values placed there are available during the Claude Code session, and they can reference GitHub secrets:

```yaml
- name: Deploy with custom environment
  uses: anthropics/claude-code-base-action@beta
  with:
    prompt: "Deploy the application to the staging environment"
    settings: |
      {
        "env": {
          "ENVIRONMENT": "staging",
          "DATABASE_URL": "${{ secrets.STAGING_DB_URL }}"
        }
      }
    claude_args: '--allowedTools "Bash(git:*),Read,Glob,Grep"'
    anthropic_api_key: ${{ secrets.ANTHROPIC_API_KEY }}
```

Here `ENVIRONMENT` is a plain value, while `DATABASE_URL` comes from the secret `STAGING_DB_URL`. The `settings` input also accepts a path to a settings JSON file in place of inline JSON.